A volunteer judge for a civic prize keeps a dozen browser tabs open for each nominee and asks whether there is a better way to see a person's work in one place. Reviewers at Brian Impact Foundation once worked much the same way, running laborious manual searches to gather information about each prospective fellow. The foundation's Claude-based platform, BEES, changed that by surfacing information in a custom web app. The app is designed to make it easy to review everything about a prospective candidate or applicant, including various kinds of information that might help the foundation understand their work as an innovator. Project director Soomin Syd Kim said in Anthropic's case study: "This is really huge in terms of improving efficiency in resource allocation."